A support engineer tests her Claude Code plugin on two Windows laptops. On one, a hook logs a path like `C:/Users/you/...`. On the other, which has no Git Bash, the same hook logs backslashes, and her string comparison fails.

Both results match how Claude Code fills in plugin path variables such as `${CLAUDE_PLUGIN_ROOT}`, the plugin's installed location. On Windows, most substituted paths use forward slashes. Native backslashes are kept in two cases:

- An exec-form hook, the form that lists its arguments in `args`.
- A hook that runs through PowerShell, which is the default shell on Windows when Git Bash isn't installed.

The second case explains the laptop without Git Bash. Since her users may have either setup, her script should accept both separators when it compares paths.